A genealogy research assistant reasons through census records with its user, and the app sends Claude's thinking blocks back on every call, on a model with preserved thinking. Threads grow long, so the developer wants old findings boiled down and the latest exchanges left untouched, without spoiling the reasoning inside them.

Keep-tail compaction (beta, header `compact-2026-09-04`) fits: the older messages go into a compaction request, and the recent ones follow the returned summary block word for word. One of the conditions for kept thinking restricts where the history can be divided, and two positions meet it. The first lies between an assistant reply and the next `user` message. The second is the end of a request the app already made. The other conditions for kept thinking must still hold, and each tool call must stay on the same side of the cut as its result.